**VS Code plan preview in Claude Code 2.1.47**

The VS Code plan preview received three improvements in Claude Code 2.1.47. It updates automatically while Claude iterates on the plan. Commenting is enabled only once the plan is ready for review. When the user rejects the plan, the preview remains open so that Claude can revise it.